An on-call handbook at a car-wash franchise needs a go/no-go rule that a tired engineer can apply at a glance before upgrading the software that links claude.ai to the membership server.

For a Claude Enterprise MCP tunnel, the rule is a count. The cosign verification script checks the signature and provenance of the Helm chart, the `tunnel-gateway` image, and the `tunnel-client` image, and prints one `Verified` line for each artifact that passes both checks.

- **Three `Verified` lines:** go. Deploy by the same digests that were just verified. If the cluster pulls from a private registry, copy the release to that registry.
- **Zero, one, or two lines:** no go. The release must not be deployed, and the next step is troubleshooting the failed verification.

The rule applies to first installs as well as upgrades.